**Q: The Claude Tag channel update failed and all I logged was the HTTP status. Where do I find the actual reason?**

Look in the response body at `error.details.error_code`. The Claude API's beta Update Slack Channel endpoint (`POST /v1/organizations/claude_tag/slack_channels/{id}`) puts its endpoint-specific error codes in that field. The status alone is ambiguous: four different codes share HTTP 403 and two share HTTP 404. For example, `api_key_scope_missing` and `claude_tag_writes_not_enabled` both arrive as 403.

This endpoint can also return the general Claude API HTTP errors, as any method can, so your handler needs a fallback for failures outside the endpoint's own list of codes. Log both the status and `error.details.error_code` when it is present.